**Which of two models used fewer tokens per coding task?**

A little over a third of the cache reads and a little over half the output tokens: that was the lighter model's workload relative to Claude Sonnet 5.5 running at its default effort, `high`. Cache reads are prompt tokens that the Claude Platform serves from its prompt cache, and effort is the setting that trades cost for intelligence. The model doing less work was Claude Opus 5.5 with effort at `low`. Anthropic measured this on 478 SWE-bench Pro problems, a subset of a public benchmark whose tasks models may partly recall from training.